**`refused the connection (HTTP 403)` and `(HTTP 503)` at runner start**

`refused the connection (HTTP 403)` appears when a Claude Code self-hosted runner exits at start behind the self-hosted Agent Proxy. Check whether a device in front of the proxy refused the runner. If none did, contact your Anthropic account team, because your organization's compliance settings may not allow the proxy. For `refused the connection (HTTP 503)`, check the causes of the `proxy unavailable` error that occurs on requests through the Agent Proxy.